It is late on a Friday, and Owen, a freelance web developer, has finished a feature for a client's site. He has opened a pull request but has no colleague to look it over. How can he get feedback before merging?

If he has installed the Code Review plugin from the Claude marketplace on claude.com, one command is enough. On the PR branch he runs:

```
/code-review
```

The command works on any PR branch and launches the full automated review. The system analyzes his changes, scores the potential issues for confidence, and posts actionable feedback directly to GitHub. Only high-confidence issues become comments, with a default threshold of 80 out of 100. Owen should make sure that his pull request is no longer a draft, because the plugin skips drafts automatically.